Putting a signature on a Data Processing Agreement binds the company to specific data-protection obligations, and those obligations flow to regulators and to data subjects. Non-lawyer users are told this, and told that signing is a legal act, at the point where they move to sign or countersign. The warning is the opening of the signing gate in `dpa-review`, a skill that Anthropic publishes in the privacy-legal plugin of its claude-for-legal repository.